Organizations running Claude Opus 5.5 under Legacy ZDR, the legacy zero data retention arrangement, start a move to Claude Fable 5.2 with retention, not with code. Claude Fable 5.2 requires 30-day data retention unless Anthropic expressly authorizes otherwise, so they either turn on 30-day retention for the workspace or ask their Anthropic account team to confirm eligibility. Skipping this means each Claude API request to the new model gets a 400 `invalid_request_error`. With retention settled, they swap `claude-opus-5-5` for the new model ID, `claude-fable-5-2`.